No new chart version and no additional change to the values belong in the upgrade that makes setup run again on a Claude Enterprise MCP tunnel whose setup-created certificate authority (CA) you just deleted. Argo CD users trigger it by starting a manual sync. Helm users run `helm upgrade` at the recorded version and digest, followed by a rollout check and a gateway pod listing:

```bash
helm upgrade mcp-tunnel \
  oci://us-docker.pkg.dev/anthropic-public-registry/charts/tunnel:<chart-version>@<chart-digest> \
  -n mcp-tunnel \
  -f values.yaml &&
  kubectl -n mcp-tunnel rollout status deployment/mcp-tunnel &&
  kubectl -n mcp-tunnel get pods -l app.kubernetes.io/component=gateway
```